**Self-test: five situations with dynamic workflows**

Each case concerns Claude Managed Agents (beta), where an agent can write a workflow and start a run of it, divided into phases and threads. The workflow's text is available only by asking the agent to print it, in a paid turn, once the work is finished. Decide whether that turn is worth taking.

1. A nightly job must log how each run ended and what it cost.
2. You rewrote the agent's `system` prompt, and the first run since then has just ended.
3. During a run, one phase was open and no thread was created.
4. The same task gave different results on Monday and on Tuesday.
5. A finished run needs a closer look, but the primary thread shows `agent.thread_context_compacted`. A colleague suggests running the task again and printing that workflow.

**Answers**

1. Not needed. The workflow text plays no part in following a run or in reporting its result or cost.
2. Worth reading. The first run after a system prompt change is one of the occasions that justify it.
3. Worth reading, after the run has ended. An open phase in which no thread is created is another such occasion.
4. Worth reading. Results that vary from run to run are the third.
5. Asking is still possible, but after a compaction on the primary thread the agent may no longer have the workflow it started the run with and may be unable to print it. The colleague's idea fails, since a new run comes with a new workflow and leaves the earlier one unrecovered. If the agent has lost it, the run's events and threads are what remain.